**Silence before the first stream event on requests that fall back**

*Newbie here. A few of my Claude API streams with the server-side fallback beta sit quiet at the start, then open with a model I didn't request. Is my connection flaky?*

This pattern matches a refusal that came before any output. Your requested model declined without writing anything, and the API holds the first event until the fallback attempt starts. That hold is the wait you noticed.

Because the stream opens on the fallback attempt, `message_start` names the fallback model instead of the one you asked for. The first block is the `fallback` block, which records the handover in its `from` and `to` fields, and the answer follows it. A refusal partway through looks different: there, `message_start` names the requested model.